bitbucket.org, codeberg.org and gitea.com are hosts for which Claude Code creates no issue reference link. If the repository that Claude Code identifies from your git remote is on one of the three, a mention such as `owner/repo#123` in Claude's reply stays plain text. Remotes on github.com, a GitHub Enterprise host or gitlab.com do get a clickable link.